With the cursor at the bottom of an AWS KMS key policy, a developer for a ferry-timetable assistant is about to paste in a second rule that lists the allowed Claude workspaces, leaving the original rule above it.

Anthropic's workspace-limited rule for CMEK (your own AWS KMS key on Claude Platform) is a replacement. It carries the same statement ID as the one from setup:

```json
"Sid": "AllowAnthropicCMEKCrypto"
```

The developer finds the statement with that `Sid` and puts the new version in its place, filling in the Anthropic organization ID and the compartment ID (the workspace's identifier in the policy) of every workspace that uses the key. The setup policy lets all workspaces in the organization use the key, while the replacement shuts out unlisted ones.

One exception matters here: if the key already protects data, the policy needs one more statement in addition to the replacement.